Overdue filings come first, followed by filings due within the chosen number of days, each shown alongside its registered agent. After those come filings made in the last 90 days, filings of unknown status that need confirmation from the registered agent, filings managed by a local agent, and finally a good-standing block. That is the layout of the report that `--report` produces in the entity-compliance skill, part of the corporate-legal plugin in the `anthropics/claude-for-legal` repository.